A furniture-resale marketplace has a different listing layout for sofas, lamps and wardrobes. Code assembles each layout from database rows when a seller uploads a description, so no class for it exists anywhere. Claude's replies currently arrive in whatever shape the prompt happened to suggest.

Claude structured outputs fit this: the request carries a JSON schema, and Claude's response follows it. The schema can be plain JSON, the form to choose when it comes from a file, an OpenAPI spec or code that builds it at runtime, and not from a language type. In Python:

```python
import anthropic

fields = ["material", "colour", "condition"]  # read from the database
schema = {
    "type": "object",
    "properties": {f: {"type": "string"} for f in fields},
    "required": fields,
    "additionalProperties": False,
}
response = anthropic.Anthropic().messages.create(
    model="claude-opus-5-6",
    max_tokens=1024,
    messages=[{"role": "user", "content": "Describe: green velvet sofa, lightly worn."}],
    output_config={"format": {"type": "json_schema", "schema": schema}},
)
```